**"Lay the groundwork" in AI Fluency for Scientists (beta)**

"Lay the groundwork" opens the Claude Academy course AI Fluency for Scientists (beta). It advises that, before giving an AI your work, you develop a plan for how you will collaborate with it and for what data you feel comfortable sharing with it. Learners finish this part with an understanding of different approaches to collaborating with AI and with rules for what they want to share.